**Sent my first EFS test request at 2:00, and the first object showed up at 2:07. So I'm clear at 2:10?**

No, the earliest time is 2:17. For a new Enterprise Frontier Safeguards (EFS, beta) workspace on Claude Models on Google Cloud (Anthropic managed), the 10 minutes are counted from the arrival of the first new object under `safeguards-data/slab/` in your organization's folder of the bucket. The time of your first request doesn't start the count. Until 2:17, that workspace gets test requests with no sensitive data and nothing else, while your traffic stays on your existing workspaces.

Two other conditions apply before real traffic. If another workspace already sends data to the bucket, ask your Anthropic account team first. Also confirm on the Workspaces page that **Cases, transcripts** under **Data retention** shows your bucket.